**Q: For Zoom Virtual Agent on Android, multi-window support has to be turned on in the WebView, right? And is WebView setup the very first thing I do?**

A: Neither is quite right. In the Android WebView lifecycle from the virtual-agent skill of the Zoom plugin for Claude (a partner-built plugin in Anthropic's knowledge-work-plugins repository), multi-window support is optional. The WebView configuration step names two items: `JavaScriptEnabled`, and multi-window support, which is the one marked optional.

Configuring the WebView is also the second step rather than the first. The lifecycle opens with building an intent that carries the URL and the policy flags. WebView configuration follows that, and the later steps, such as injecting the user context config and the bridge script, come after both.